**I've read that the VillageSQL extension builder splits the work among several roles with checkpoints. Is that right?**

Yes. The vsql-extension-builder skill in the VillageSQL Skills plugin, which builds extensions for VillageSQL (MySQL with extensions), runs its workflow through five specialized personas: Product Strategist, Architect, Team Lead, CTO and End-User. Each persona owns distinct phases, and those phases carry strict quality gates. The plugin's Claude marketplace listing says that before delivery every extension passes four things: feasibility analysis, incremental implementation with parallel code review, a CTO quality audit, and live user acceptance testing.